"Where do I say which project this call belongs to?" asks a developer at a ski-resort booking service. The company uses the Claude API today and is evaluating cloud platforms.

The project area is called a workspace, and the answer depends on the platform. On the Claude API, the Developer API key's type and scope decide where a request runs. A key scoped to one workspace can access only that workspace's resources. A key scoped to the organization needs a workspace ID header on each Claude API request to choose the workspace.

Those key types don't apply on two cloud platforms, where the request itself names the workspace. On Claude Platform on AWS, the workspace goes in the `anthropic-workspace-id` header. On Claude Models on Google Cloud (Anthropic managed), it goes in the base URL. On both, the cloud provider's identity and access management (IAM) controls who can call the API in a workspace.